**Hiding a workflow until you call it**

Nasser has a `/deploy` workflow in Claude Code that he only ever starts himself, plus one written by a colleague that he rarely needs. He would like neither to take up room in Claude's context during ordinary coding, and he doesn't want to alter his colleague's file.

Both are skills, markdown files of instructions. By default, a skill's description loads at session start and appears in every request. For his own skill, Nasser adds this line to its frontmatter:

```yaml
disable-model-invocation: true
```

That keeps the description out of Claude's context, and nothing from the skill loads until he invokes it by typing `/deploy`.

For a skill he didn't write, he sets `skillOverrides` in settings. It has the same effect without editing the skill's file.